Claude Tag lets connections be added to it. Claude Tag is the Anthropic product that brings Claude into a team's Slack workspace, where people tag Claude to hand it work that belongs to the team. Adding connections has its own reference guide on claude.com, as do initial setup, spend limits, and security and data handling.